**Why a gateway matters when testing preserved thinking**

Between an application's harness and the Claude API there may be a proxy or gateway, and that layer can remove the `block_binding` field or the `anthropic-beta` header from requests. With either gone, the preserved-thinking check may not run as requested on a model such as Claude Sonnet 5.5, and an edited history shows no dropped thinking block. Exposing this requires test traffic that crosses the same hops as live traffic. The `--self-test` run of the Python script `drop_block_probe.py` therefore belongs on the route that production takes.